A `[runner:log]` line that ends with `was paused or too slow` comes from a Claude Code self-hosted runner that kept running and needs no restart. The line names a stream, stdout or stderr. Until that stream was read again, the runner discarded everything except its newest 256 KiB of lines. If the runner was started with `--log-file`, the discarded lines are in that file. Self-hosted environments are in public beta on Team and Enterprise plans.